**Programmatic tool calling (code mode)**

Programmatic tool calling, sometimes called "code mode", gives Model Context Protocol (MCP) clients a way to compose tool calls. The model does not call tools directly. It writes code that calls the tools, the code executes in a sandboxed environment, and only the final result returns to the model. The pattern allows more efficient use of MCP tools and resources, but it requires the client to implement a sandbox environment.